Time to first token (TTFT) is a latency metric for the Claude API. It measures the interval from when the prompt is sent until the model generates the first token of its response. TTFT is particularly relevant with streaming, the feature that sends back a response before the full output is complete, when the goal is to give users a responsive experience.